**Doubling waits between Zoom RTMS reconnects**

Delays of 2s, 4s, 8s and onward are what a code comment gives for the reconnect schedule in the Zoom plugin's Real-Time Media Streams (RTMS) bot example, found in Anthropic's knowledge-work-plugins repository. Each attempt waits twice as long as the one before, and a successful reconnect sets the attempt counter back to 0 so that a later drop starts from the base delay. This exponential backoff is computed inside `ResilientRTMSConnection` as `reconnect_base_delay_ms * Math.pow(2, reconnectionAttempt - 1)`.

```javascript
await sleep(delay);

try {
    await this.connect();
    console.log('[RECONNECT] Successfully reconnected');
    this.reconnectionAttempt = 0;  // Reset counter
} catch (error) {
    console.error('[RECONNECT] Failed:', error.message);
}
```